**Add or replace? The Haiku coding prompt for the advisor tool**

*Haiku 4.5 executor, nearly all code edits. Do I append the Haiku-specific advisor prompt after the usual suggested blocks?*

Replace them. For the advisor tool (beta, Claude API), where an executor model consults a stronger advisor model during a task, Anthropic suggests two standard system prompt blocks for coding: one on when to call the advisor, and one on how to treat its advice. The alternative block for Claude Haiku 4.5 takes the place of both. It already carries that timing and advice guidance, then adds a nudge to consult on design questions and a mandatory consult before the first state-changing action. The swap is meant for Haiku executors whose workload is predominantly coding or write tasks, which matches yours.